Two documents are fingerprinted when a primary owner enables the HIPAA configuration by self-serve: the Business Associate Agreement that was accepted, and the HIPAA setup guide current at that moment. The Compliance API feed (`GET /v1/compliance/activities`) stores each as a SHA-256 digest in hex, in `baa_content_hash` and `setup_guide_content_hash` respectively. The agreement also gets a version label, for example "2026-05-06", in `baa_version_label`. All three belong to the activity `org_hipaa_self_serve_enabled`.